"A break that comes with a state migration" is an allowed case in REVIEW.md of the Anthropic Terraform provider. A resource type may be renamed, or one of its attributes may change type, shape or name, when the same pull request migrates existing state. A resource created under the base branch must still plan, apply and destroy under the head, meaning the provider built from the pull request. A changed attribute needs a schema `Version` bump and a `StateUpgrader`, while a renamed resource type needs `MoveState`. Data sources and the provider block have no state to migrate, so the case never covers them.